**`initial_events.user_define_outcome`**

`user_define_outcome` is one of the three nested attributes of `initial_events`, the events sent to each session right after creation, in the Anthropic Terraform provider's `anthropic_beta_deployment` data source. It has three read-only attributes. `description` is a string saying what the agent should produce, and it is the task specification. `max_iterations` is a number. `rubric` says how to grade the outcome.

```text
initial_events.user_define_outcome.description      (String)
initial_events.user_define_outcome.max_iterations   (Number)
initial_events.user_define_outcome.rubric           (Attributes)
```